The HTML close page from the month-end-prep skill, in Anthropic's Small Business plugin, has a fixed layout. Revenue, gross margin percent and net income appear as stat tiles, each with its month-over-month change as a context line. Reconciliation results form a table, while the P&L narrative and the open-items checklist each get their own panel. Every flag has a status pill: good for reconciled, warn for missing receipts and uncategorized items, and critical for unresolved settlement gaps and duplicates.